# Worked Example: What US-Only Inference Adds to a Claude Enterprise Bill

An Owner on a usage-based Claude Enterprise plan wants to estimate the cost of US-only inference, the setting that keeps Claude's model processing on servers in the United States.

The billing rule depends on the model. While the setting is on, usage of Claude Opus 4.6, Claude Sonnet 4.6, and later models is billed at 1.1x standard API rates. Requests on Claude Opus 4.5, Claude Sonnet 4.5, Claude Haiku 4.5, or earlier models are billed at the standard rate.

Suppose one month's usage, priced at standard API rates, looks like this. The dollar amounts are illustrative.

| Model | At standard rates | Multiplier | With US-only inference on |
|---|---|---|---|
| Claude Opus 4.6 | $1,000 | 1.1x | $1,100 |
| Claude Sonnet 4.6 | $600 | 1.1x | $660 |
| Claude Haiku 4.5 | $400 | none | $400 |
| Total | $2,000 | | $2,160 |

Usage rises by $160, all of it from the two 4.6 models. Seat fees are missing from the table on purpose: the 1.1x rate touches usage only, so the seat line on the bill is the same with the setting on or off.

The Owner should base the estimate on activity in every Claude app, since the setting spans all of them, including Claude Code and Claude Desktop.

This calculation is not the right one for every organization. If the organization opted out of global routing earlier, or its contract already requires US-only inference, the setting is locked on and its existing pricing terms continue to apply. Such an organization should bring pricing questions to its account team.